An advisor discussed a family's private fund holdings with CAISey, CAIS's assistant, last week, and now wonders whether Claude will pick up that conversation while preparing for a meeting. In Anthropic's Claude for Financial Advisors plugin (GitHub repository anthropics/claude-for-financial-advisors), the file `providers/cais/ask-caisey.md` tells Claude not to. A read of CAIS, meaning a lookup that asks CAISey about a client's alternative investments or a fund through the `ask_caisey` tool, opens its own thread. Its first question therefore carries no `session_id`. A session ID is never one to use if it was handed over in the read's dispatch, listed by `list_caisey_sessions`, or seen anywhere else. Claude is told never to list, read back or continue an earlier thread, even when it was handed the tools that do those things. The new thread appears in the signed-in advisor's CAISey history.